A consultant hired by a wealth management firm has one afternoon to connect Claude in Office to the firm's own cloud. He sees three chores ahead: cloud resources to create, an administrator's approval to obtain, and a configuration file to produce. He would like a single guided path through them.

The claude-for-msft-365-install plugin, in Anthropic's anthropics/financial-services repository, has a command that covers all three. With the plugin installed, he types this inside the session:

```
/claude-for-msft-365-install:setup
```

The command is an interactive wizard. It provisions cloud resources, handles admin consent, and writes the manifest, the XML file for the Claude Office add-in. Later, he would re-run the wizard only to regenerate that manifest with new options.